Writing tokens to the cache on Claude Opus 4.5 costs more than sending them as ordinary input, and reading them back costs much less. Against a base input price of $5 per million tokens, a write with a 5-minute duration is $6.25 per million and a write with a 1-hour duration is $10 per million. A read is $0.50 per million, a tenth of base input on this model. These are the prompt caching rates specific to Claude Opus 4.5.